Anthropic-hosted cloud sessions in Claude Code ignore more of a repository's flag and plugin delivery settings since version 2.1.327. One variable is named specifically: a repository's `CLAUDE_CODE_DISABLE_NONESSENTIAL_TRAFFIC` now acts at most as `DISABLE_TELEMETRY`. The limit is described for values that come from the repository in these hosted cloud sessions.